**Questions and answers on HubSpot setup in social-content-engine**

The social-content-engine skill in Anthropic's Small Business plugin gives Claude instructions for staging social posts in HubSpot. These answers cover access, campaigns, timing and captions.

**Where do the API calls go, and how are they authenticated?**
The base URL is `https://api.hubapi.com`. Authentication uses a Bearer token, which can be an OAuth 2.0 token or a private app token.

**What if nobody knows which HubSpot plan the business has?**
Claude is told to call `GET /crm/v3/objects/companies?limit=1` and inspect `subscriptionType` on the account. Should the social endpoints answer with a 403, Claude explains that campaign staging needs Marketing Hub Professional and offers to export a scheduling CSV in its place.

**What goes into a new campaign?**
A request to `POST /marketing/v3/campaigns` carries a `name`, a `startDate`, an `endDate`, a `currencyCode` and a `utm` object holding `source`, `medium` and `campaign`. The currency code is read from the Business context block (AUD is the skill's example). The response contains an `id`, which Claude saves so that social posts can be associated with the campaign.

**What time is a post scheduled for?**
Unless the owner asks for something else, it is noon local time in the owner's timezone. The `scheduledAt` field is written in ISO 8601 with a timezone offset, and it has to be later than the moment the API call is made.

**Can Claude stage a caption that was reworded at the last minute?**
Only the approved caption may be staged. An edit made afterwards that skipped the skill's Checkpoint 3 does not count as approved and is not the text to stage.